**String values inside `usage` in a Claude Messages API response**

Not everything under `usage` is a number, which matters for code that loops over that object to add up tokens. The sample reply to `POST /v1/messages` on the Claude Messages API has three string values there: `"global"` once and `"standard"` twice. The value `"global"` belongs to `inference_geo`. The two `"standard"` values belong to `service_tier` and `speed`. Their paths in the response are:

```
usage.inference_geo   "global"
usage.service_tier    "standard"
usage.speed           "standard"
```